**Q: I assumed that the Zoom Video SDK on Linux only gives you one combined audio stream, so there's no way to get a single participant's audio. Is that how it works?**

No, both forms are available. As shown in the Zoom plugin's Linux Video SDK guide in Anthropic's knowledge-work-plugins repository, raw audio reaches your app through two callbacks on `IZoomVideoSDKDelegate`. `onMixedAudioRawDataReceived` delivers the mixed audio. `onOneWayAudioRawDataReceived` delivers per-user audio and takes a second argument, an `IZoomVideoSDKUser*`. Both pass the audio as an `AudioRawData*`, which holds PCM 16-bit samples, meaning raw uncompressed audio.

```cpp
// In IZoomVideoSDKDelegate
void onMixedAudioRawDataReceived(AudioRawData* data) override {
    char* buffer = data->GetBuffer();           // PCM 16-bit
}

void onOneWayAudioRawDataReceived(AudioRawData* data, IZoomVideoSDKUser* user) override {
    // Per-user audio
}
```